**`agent.tool_use` for a paused `bash` call**

`agent.tool_use` is the event that shows a call to an agent toolset tool in Claude Managed Agents (beta). For a `bash` call held by the `always_ask` permission policy, it carries the event `id`, the tool `name`, the `input`, the outcome in `evaluated_permission`, the responsible policy in `evaluation`, and a `processed_at` timestamp:

```json
{
  "type": "agent.tool_use",
  "id": "sevt_01def...",
  "name": "bash",
  "input": {
    "command": "pip install -r requirements.txt"
  },
  "evaluated_permission": "ask",
  "evaluation": {
    "type": "always_ask"
  },
  "processed_at": "2026-03-25T14:01:45Z"
}
```